**Verifying webhook signatures with the Anthropic PHP SDK**

Signature verification for beta webhooks in PHP has been handled by `unwrap` since 2026-08-31, when its behavior was changed to check signatures. A companion named `parse_unverified` appeared on the same date. Organization compliance settings in the Admin API also gained support then. The Anthropic PHP SDK release responsible for these changes was version 0.45.0.